**How do I get tool content into my Claude Code traces?**

Set `OTEL_LOG_TOOL_CONTENT=1`. Claude Code then includes tool content in the `tool.output` OpenTelemetry span event. Tracing has to be in use for this to work, and the option is disabled by default to protect sensitive data.

Its scope is that span event. Span attributes can carry tool content as well, but they do so under gates of their own rather than this variable. Put the setting in your shell, user settings, or managed settings. Claude Code ignores it in project and local settings, with the exception of off values.

```bash
export OTEL_LOG_TOOL_CONTENT="1"
claude
```